**Q: Why is the assistant-ui Managed Agents quickstart so suspicious of the session ID? My own frontend is the thing sending it.**

The ID arrives from the browser, and the assistant-ui × Claude Managed Agents quickstart in anthropics/claude-quickstarts treats it as untrusted for two reasons. First, the session ID, which identifies a conversation, becomes an API path parameter when the server calls Anthropic. Second, the server's Anthropic credentials can see every session in the workspace, including sessions that belong to other agents. A server that forwarded any ID unchecked would be using those broad credentials on whichever session the client named. The quickstart's setup guide states the rule as "Never trust a conversation ID", and the code sends every session-touching route through a gate function, `ownedSession()`.